Kwame built a tool that uses Claude to sort incoming customer messages into categories. His manager asks whether it is good enough to keep, and all Kwame has is a handful of examples that looked right to him.

For a Claude-based classification system, meaning one that assigns a category to each input, three key metrics answer that question. They are named in an evaluation answer in the Claude Cookbook guide "Retrieval augmented generation" (July 2, 2024):

- **Accuracy:** the percentage of correct predictions.
- **Cost:** the average cost per classification.
- **Speed:** the 95th percentile response time.

Kwame can run a batch of messages whose right categories he already knows and report all three numbers together. Cost is expressed as an average for each classification, while speed is measured at the 95th percentile rather than as an average.